**Q: My LlamaIndex SubQuestionQueryEngine query finished and the log is full of partial answers. Where is the final text, and how do I show it nicely in Jupyter?**

Read it from the `response` attribute of the object that `aquery` returns, so `response.response` if you named the result `response`. The partial answers in the log belong to the sub-questions that the engine split your query into. The Claude Cookbook notebook "SubQuestionQueryEngine" (March 1, 2024), which uses Claude through LlamaIndex in Python, wraps the final text in an HTML paragraph with a 20px font:

```python
from IPython.display import HTML, display

response = await sub_question_query_engine.aquery("Compare the investments made by Uber and Lyft")
display(HTML(f'<p style="font-size:20px">{response.response}</p>'))
```

Here `sub_question_query_engine` is the engine built with `SubQuestionQueryEngine.from_defaults`. The notebook also calls `nest_asyncio.apply()` beforehand, a step needed only in Jupyter.